**Q: I thought AI was only for answering my questions. How could it help me figure out what I personally want from a career?**

Reverse the direction and have it ask you. In the self-reflection stage of Claude Academy's "AI in career planning" lesson (AI Fluency for Students), Claude or another AI poses the questions and you answer. They should explore what energizes you versus what drains you in your current activities, and which trade-offs you'd accept, such as salary vs. flexibility or stability vs. growth. They should also cover your values and how different careers might align with them, how you define success beyond job titles, and which skills you truly enjoy using as opposed to ones you just happen to have.